**Migration note: moving a build agent from a self-hosted sandbox to a `cloud` environment**

Claude Managed Agents (beta) offers two kinds of sandbox. Our agent currently uses a self-hosted one, which runs on our infrastructure and contains only what our worker provides. A cloud sandbox is an isolated Linux container on Anthropic-managed infrastructure, stocked in advance with languages, databases and utilities that need no installation. This note lists what to check before the move.

**Machine limits.** The cloud sandbox is Ubuntu 24.04 LTS on x86_64 (amd64). It offers up to 8 GB of memory and up to 10 GB of disk. Our checkout, dependencies and build output have to fit within that disk space together.

**Network.** Each environment is given a network mode, `unrestricted` or `limited`. We need to pick one when we define the environment.

**Compiled and server-side toolchains.** We compare our pinned versions with what the cloud sandbox ships:

| Language | Provided | Tooling |
| --- | --- | --- |
| Go | 1.27 | Go modules |
| Rust | Stable toolchain (rustup) | Cargo |
| Java | OpenJDK 21 | Maven, Gradle |
| PHP | 8.3 | Composer |
| C/C++ | GCC 13 and Clang | make, CMake, Ninja |

Python, Node.js and Ruby are installed as well.

**Screenshot step.** Our worker script calls a browser by name from `PATH`. That will not find Chromium in the cloud sandbox, where it lives at `/opt/pw-browsers/chromium` and is off `PATH`. We will use the pre-installed Playwright, which exists for Node.js and for Python's `python3` interpreter. It locates Chromium unaided because `PLAYWRIGHT_BROWSERS_PATH` is already set to `/opt/pw-browsers`.

**Scope.** None of these specifications apply to any agent we leave on a self-hosted sandbox.